**`REQUEST_TIMEOUT_SECONDS` in the Claude orchestration-mode example**

`REQUEST_TIMEOUT_SECONDS` is a constant set to 600 in Anthropic's Python orchestration-mode example for the Claude API, where a main agent fans subtasks out to parallel subagents. Each subagent passes it as the `timeout` argument of every `client.messages.stream` call, so the limit applies per request. With each call bounded, a dropped connection degrades the one subagent that suffered it, and the whole run does not stall.

```python
REQUEST_TIMEOUT_SECONDS = 600

# argument in each subagent's client.messages.stream(...) call
timeout=REQUEST_TIMEOUT_SECONDS,
```